**Exact beta header value for self-hosted sandboxes? I expected something with "self-hosted" in the name.**

The value is named after Managed Agents rather than the sandbox feature:

```text
managed-agents-2026-04-01
```

That is the one required beta header for self-hosted sandboxes in Claude Managed Agents, the feature that runs an agent's tool execution in infrastructure you control while Anthropic keeps running the agent. Beta headers give access to experimental features and new model capabilities before they become part of the standard API. Self-hosted sandboxes are in beta on every model, on the Claude API, Claude Platform on AWS, and Claude Models on Google Cloud (Anthropic managed), so choosing a different model doesn't remove the requirement for `managed-agents-2026-04-01`.